**`allowedEgressHosts` and automatic plugin updates**

`allowedEgressHosts` applies inside the sandbox, so it doesn't limit the requests that Claude Code makes for automatic plugin updates in Code sessions of Claude Desktop on third-party (3P). Those requests run outside the sandbox and go to these places:

* Each marketplace is fetched from its own host, with the user's Git credentials.
* A plugin's files come from another host if the marketplace names one.
* Anthropic's official marketplace comes from `downloads.claude.ai`, or from GitHub if that request fails.
* Anthropic's list of plugins is read from `api.anthropic.com`.